# Troubleshooting the "Email updates from Anthropic" setting (Claude Enterprise plans)

This setting determines whether members of an Enterprise organization receive Anthropic's emails about new features, tips, and occasional offers.

**I can't find the setting.** Check your role first. Owners, Primary Owners, and members whose custom role includes Owner access can change it. The setting also isn't available for every Enterprise organization, so if you're an Owner and don't see it, contact Support.

**The switch was off before I touched it.** Your organization may have asked Anthropic to stop emailing its members before this setting existed, in which case it may already be off. You can leave it that way or turn it on.

**I changed the switch and saw no confirmation.** That is expected. Saving is automatic, with no Save button and no confirmation message, and the switch position reflects the current setting. When a change doesn't save, you see "Email updates from Anthropic could not be saved. You can try again."

**A member got an update after I turned it off.** Changes can take some time to take effect, and members may still receive an email in that period. Turning the setting on has a similar lag: the switch shows as on immediately, though the change itself can take longer.

**Our setting is on, but one member gets no updates.** One possible cause is a second organization. Someone who belongs to more than one organization stops receiving these emails if any organization they belong to as a member has the setting off.